A private equity principal marks up a draft: one slide is a wall of prose, another mixes three bullet styles, two side-by-side boxes use different type sizes, and some text fades into its background.

Each complaint has a listed remedy in the Common Failures table of the pitch-deck skill, which belongs to the Pitch Agent plugin in Anthropic's financial-services repository. Unstructured text dumps are broken into bullets using ✓, × and •; elsewhere the skill assigns ✓ to included items, × to excluded items and • to neutral lists. Inconsistent bullets are fixed by defining a style once and applying it to all. Inconsistent fonts across boxes are fixed by standardizing boxes at the same level, such as "Segments Included" and "Segments Excluded." Poor contrast between text and background calls for auditing every text element.